**Q: Some Claude Code skills have shell commands embedded right in their text. How can I keep those from running?**

Those are inline shell commands, written as `` !`...` `` or in ` ```! ` blocks. The Boolean setting `disableSkillShellExecution` is unset by default, so they can run. Turn them off like this:

```json
{
  "disableSkillShellExecution": true
}
```

Instead of running each command, Claude Code substitutes the text `[shell command execution disabled by policy]`. The rule covers skills and custom commands from user, project, plugin, synced, or additional-directory sources. Two groups are exempt and can still run inline shell: bundled skills, and skills deployed through managed settings.